**Question:** If I use `/cd` in Claude Code to move to a different project, I have to restart with `--resume` before that project's hooks and MCP servers load, right?

**Answer:** That was the behavior before Claude Code 2.1.246, but it no longer applies. Version 2.1.246 improved `/cd` so that the new directory's configuration takes effect right after the move instead of on `--resume`. This covers the directory's project settings, its hooks, the servers defined in its `.mcp.json` file, its skills and its agents.

One condition stays in place: the `.mcp.json` servers still go through the usual approval prompt, so moving into a directory with `/cd` does not skip that step.